A product manager starts a task without memory so that Claude brainstorms feature names with no saved notes in play. Midway, he asks Claude to look up last month's naming discussion, and Claude can't.

In Claude Desktop on third-party (3P), Claude reads a user's other sessions on the device through a search or a list of tasks. From a task or chat without memory, Claude can't search. In Claude Desktop 20.10192.0 or later, it also can't use the list of tasks from such a task. To pull in the old discussion, he asks from a chat or task that has memory, or pastes the text in himself.

The limit runs one way. Other chats and tasks can still find his brainstorm through the search, so starting without memory doesn't hide a session.